A `max_tokens` stop in the Claude Messages API has two remedies. The value `stop_reason: "max_tokens"` says the response reached the `max_tokens` limit given in the request, and the application can either raise that limit or continue the response. If the request enables Resumable Messages (beta), use that feature's steps instead. This Python snippet detects the condition.

```python
client = anthropic.Anthropic()
response = client.messages.create(
    model="claude-opus-5-6",
    max_tokens=10,
    messages=[{"role": "user", "content": "Explain quantum physics"}],
)

if response.stop_reason == "max_tokens":
    print("Response was cut off at token limit")
```